**Do I have to run SQL for everything with the Allium connector in Claude, or is there something prebuilt?**

SQL is optional for some questions. Allium's listing in the Claude marketplace presents two routes to blockchain data: running SQL across 135+ chains, or pulling ready-made metrics. The ready-made metrics cover four areas, which are stablecoins, DEXes (decentralized exchanges), lending, and RWAs (real-world assets). Someone asking about stablecoins or lending in Claude can therefore start from a metric that Allium has already prepared, and turn to SQL when they want to query the tables directly.